**Q: If a cost optimization for the Claude API obviously makes sense on paper, do I really need to test it more than once?**

Yes. The Claude Cookbook guide "Cost Optimization on the Claude API" (August 9, 2026) stresses multiple eval trials per lever, because levers that seem promising in theory can have negative downstream effects in practice. It ran each lever twice against a 10-claim eval, and the trials did not always agree. Tool search deferral scored 8/10 and then 9/10, compaction scored 10/10 and then 9/10, and low-effort Sonnet with an Opus advisor cost $0.0754 per task in one trial and $0.0498 in the other. A single run would have hidden each of those swings.